**Q: Two variables in my shell, `ANTHROPIC_API_KEY` and `ANTHROPIC_AUTH_TOKEN`. The token is newer, so the Anthropic Terraform provider prefers it, right?**

No. Age doesn't matter, because the provider takes the first credential it finds in a fixed order. If your provider block has no `profile`, `api_key` or `auth_token`, the next place it looks is `ANTHROPIC_API_KEY`, and that key gets used. `ANTHROPIC_AUTH_TOKEN` comes right after it in the order, so it only applies when the API key variable isn't set.

Both variables rank above the remaining sources, which the provider tries in this sequence: the profile named by `ANTHROPIC_PROFILE`, then the federation environment variables, then the active profile. To run with the token, unset `ANTHROPIC_API_KEY` or set `auth_token` in the provider block.